**Q: Niteshift multi-agent orchestration: what does it do?**

It lets a user hand agents a goal to reach, after which the agents spin up multiple dev environments. Niteshift, a cloud agent platform powered by Claude and the Claude Code harness, calls this capability "Multi Agent Orchestration." The company names two uses that the multiple environments support. One is scaled experimentation. The other is sub-agent delegation, in which work is handed off to sub-agents. In both cases the user supplies the goal, and the agents are the ones that create the dev environments.